# Build notes for a multi-language repository using Claude Platform on AWS

A repository with services in eight languages needs one install recipe per service and one spelling of each credential option. The Claude Platform on AWS SDK client is in beta.

```bash
# Python
python3 -m venv .venv && source .venv/bin/activate
pip install -U "anthropic[aws]"
# TypeScript
npm install @anthropic-ai/aws-sdk
# C#
dotnet add package Anthropic.Aws
# Go
go get github.com/anthropics/anthropic-sdk-go/v2/aws
# PHP
composer require anthropic-ai/sdk aws/aws-sdk-php
# Ruby
gem install anthropic aws-sdk-core
# Rust
cargo add anthropic --features aws
cargo add tokio --features macros,rt-multi-thread
```

The virtual environment line guards against a PEP 668 `externally-managed-environment` failure, which `pip install` can hit on macOS with Homebrew Python or in other externally managed environments.

Java takes two dependencies, `anthropic-java` and `anthropic-java-aws`, in Gradle or Maven. The Gradle form is:

```kotlin
implementation("com.anthropic:anthropic-java:3.27.0")
implementation("com.anthropic:anthropic-java-aws:3.27.0")
```

Shared configuration has to be mapped onto each SDK's names. Python's are `api_key`, `aws_access_key`, `aws_secret_key`, and `aws_profile`.

| SDK | API key | Access key | Secret key | Profile |
| --- | --- | --- | --- | --- |
| TypeScript, PHP | `apiKey` | `awsAccessKey` | `awsSecretAccessKey` | `awsProfile` |
| Go | `APIKey` | `AWSAccessKey` | `AWSSecretAccessKey` | `AWSProfile` |
| Java | `.apiKey()` | `.awsAccessKey()` | `.awsSecretAccessKey()` | `.awsProfile()` |
| C# | `AwsClientOptions.ApiKey` | `AwsClientOptions.AwsAccessKey` | `AwsClientOptions.AwsSecretAccessKey` | `AwsClientOptions.AwsProfile` |
| Rust | `Auth::ApiKey` | `Auth::provider()` | `aws_credential_types::Credentials` | `Auth::Profile` |

One trap sits between Python and Ruby. Copying `aws_secret_key` into the Ruby service uses the wrong name, because Ruby calls that option `aws_secret_access_key`. The access key and secret key work as a pair for AWS Signature Version 4 (SigV4) signing, while an API key is sent as an `Authorization: Bearer` header.